**No wait time given, and every retry fails**

Once an organization reaches its usage tier's monthly spend cap, the Claude API answers with a 429 that continues until access resumes. That response has no `retry-after` header telling the client when to come back. A handler that assumes ordinary rate limiting would resend and keep failing. To distinguish the spend cap from a rate limit programmatically, read the error code in the 429 response.